**I'm new here and signed up for the Claude Console on my own, as an individual. Can I start scripting the IP allowlist right away?**

There is one step to take first: set up an organization. The IP allowlist belongs to an organization, and the Admin API endpoints for it (in beta) need a credential for the organization whose list you manage. Someone with an individual Claude Console account therefore creates the organization before anything else.

After that, pick a credential for the task. An access token with the `org:admin` scope reads the list, as do a Console Admin API key and a personal or service account key that isn't workspace-scoped and is linked to an account with the admin role. Replacing the list takes an access token.